**What a portfolio review may claim: the limits in `portfolio-rebalance-review`**

Claude for Financial Advisors is an Anthropic plugin for Claude Cowork, made of skills written as plain instructions. One of them, `portfolio-rebalance-review`, reviews a client's or household's portfolio: performance, drift (the distance between the allocation and its targets), and preparation for a rebalance. Four of its limits concern what the review may do and assert.

The first is about action. The skill does not execute trades, and it tells Claude never to place an order. Its buy/sell output is "a draft for advisor review — one plan for the advisor to weigh, not advice". A second, alternative approach is drafted only if the advisor requests it.

The second is about data. Holdings, tax lots and cost basis are never to be fabricated. Where a connected system doesn't confirm a figure, Claude is instructed to report that fact and leave the gap unfilled, with no invented number in its place.

The third is about judgment. The skill makes no suitability or legal determination. It lays out drift, tax impact and what each change addresses so that the advisor can weigh them, and it bars Claude from stating that a portfolio is or isn't suitable. This limit shapes the wording of the numbers: each risk and drift figure is described as within or outside a reference, never as good or bad.

The fourth is about time. No forecasts are made. When the skill compares performance, the comparison describes how a proposed allocation would have behaved over a period that has already happened. It never says how that allocation will behave.